An online travel agency has a Java endpoint that plans itineraries. The handler defines an AI agent, starts it working, and returns the result. After a busy week, the developer realizes that every customer request has produced another identical agent.

This is a known pitfall in Claude Managed Agents (beta). Agents are persistent objects, so calling `client.beta().agents().create` from the Anthropic Java SDK in the request path makes a new one each time when one would serve. In production, that create call belongs in setup.

The fix is to create the itinerary agent once, store its ID, and have the handler call only `client.beta().sessions().create` with that ID. The recommended setup defines agents as version-controlled files synced with `ant apply` from the Anthropic CLI. Creating agents in Java code is for cases where they must be provisioned programmatically, and even then the call stays in setup.